Claude auto-connect is a feature that makes connecting an app like Notion, Atlassian or Dropbox to Claude a one-time setup. Employees are then connected to the tool the first time they use it in Claude, instead of connecting each one individually. Anthropic announced it as in beta on eligible Team and Enterprise plans.